Nadia, a QA lead, is puzzled: a pull request merged on Friday while its status still said it was waiting for a person to review. She had assumed the status would hold the merge.

The status was the **Claude Approvals** check, from the Claude Approvals feature in public beta for Team and Enterprise plans as part of Claude Ship. The check blocks a merge only when two things are true. It must be a required check in GitHub, and the policy, the approval rules in `.claude/approvals.yml`, must be enforced. With the check left optional, a pull request can merge without human review.

Nadia should confirm both. In GitHub, she makes **Claude Approvals** a required check. On the pull request, she reads the check's title: if it starts with **(observe mode)**, the policy wasn't enforced when the check ran.